**Azure AI Foundry sign-in under a compliant-device policy**

A Conditional Access policy can demand that sign-in come from a compliant device. Third-party (3P) deployments of Claude Desktop that use Azure AI Foundry got a way to meet such a policy in the 2026-07-21 release, v1.24012.0. On macOS the sign-in went through Company Portal, and on Windows it went through the operating system's native account broker. No other platform was supported. Administrators selected this flow by choosing `broker` for the `inferenceFoundryAuthFlow` key.